**Q: Our Java service creates sessions on self-hosted Claude Managed Agents with `asyncTools`. We use `bedrock` and are adding a deployment in AWS GovCloud. Same code?**

Change it for the GovCloud deployment. Async tools are available with the `anthropic`, `bedrock`, `vertex`, and `foundry` inference providers, but in AWS GovCloud you should leave the field out when you create a session. The same goes for `gateway`, the provider value for your own model gateway.

The field's name depends on the language. It is `async_tools` in general, `asyncTools` in Java and PHP, and `AsyncTools` in C# and Go. Your `bedrock` deployment outside GovCloud can keep setting it.